**FAQ: why Claude Tag stays quiet in Slack**

Claude Tag is Claude working in a team's Slack channels, on Team and Enterprise plans. These answers cover common reasons for silence.

**Claude stopped joining conversations in one channel but answers when tagged. Why?**
That channel's `How Claude participates` setting is probably `Only when @-mentioned`. The default is `Respond automatically`. Only channels have this setting. A member may have changed it by asking Claude Tag in Slack, which is allowed unless `Channel member edits` is `Block`. On Enterprise, a channel manager, meaning someone delegated that channel's setup by an Owner or a Claude Tag admin, can change it even under `Block`.

**A mention returns a notice about a retired bot. What happened?**
The channel is on Legacy, the earlier Claude in Slack, either directly or through inheritance. In a paired workspace, Legacy has stopped answering in channels, and the notice is its only reply. Setting `Claude Tag version` to `New` restores Claude Tag. Make the change on the channel, on its workspace, or on the Slack page (`Default Slack access` on the earlier admin page), whichever the channel takes its value from.

**Can an admin move a channel back to Legacy?**
No. Neither a channel nor any other scope can be switched to Legacy anymore.

**Why do group DMs fail while one-to-one DMs work?**
In a workspace still set to Legacy, Claude Tag doesn't answer group direct messages. One-to-one direct messages are unaffected by that setting.